**`gpg: signing failed: No secret key` in Claude Code's Bash sandbox**

The message `gpg: signing failed: No secret key` can appear when Claude makes a GPG-signed commit while Bash sandboxing is on in Claude Code. Bash sandboxing runs Claude's shell commands in a restricted environment, and that environment hides the `~/.gnupg` folder by default. The remedy is to commit outside the sandbox. Either run the commit yourself in your own terminal, or accept an unsandboxed retry if Claude offers one.

```bash
git commit
```